A Windows administrator at an engineering consultancy pointed Claude Desktop at the SSH program that the team already likes, using the Enterprise Admin Console. Now colleagues report that remote connections fail on their Windows PCs.

Claude Desktop's `sshClientPath` key names the SSH client to use. On a Windows device that gets this key from the console, the named client makes the connection only if it is Microsoft's OpenSSH. When `sshTransport` is set to `system-openssh`, SSH connections fail under any other client, which matches what the colleagues see.

The fix is to change the console's `sshClientPath` so that it names Microsoft's OpenSSH client. While testing, the administrator should remember that at a launch, until the app downloads the console's configuration, Windows devices use the built-in SSH client whatever the console sets, so a very early connection doesn't exercise the setting.